**A nightly file-sorting job that stopped moving files**

Mei has a scheduled Claude Code run that tidies her research lab's results folder each night by moving finished output into dated directories. It runs in accept edits mode with nobody watching. After an update, she found the files still sitting where they had been.

Claude Code 2.1.340 (December 8, 2026) changed accept edits mode to ask before every `mv` command. At a terminal Mei could answer the question herself, but her nightly job is unattended. Headless, background and scheduled runs in accept edits mode need an allow rule, a permission rule that lets a matching command run, such as:

```text
Bash(mv *)
```

Once Mei adds that rule for the job, its `mv` commands are allowed. The requirement applies to each of those three kinds of run in accept edits mode.